An inventory built from List Slack Channels may include entries that aren't ordinary channels. In the Claude Tag API, a beta restricted to Claude Enterprise organizations, these entries got an ID through Claude's use in them, since a setup request for one that isn't yet set up returns `400`. They can be read, and their Slack IDs share a channel's form. Filtering them out by field isn't possible because no field flags them. When a change to one is rejected, the error message says what it is: a group direct message.